Trail summaries in a hiking app come out longer and costlier than needed. The developer proposes a request setting that makes Claude Sonnet 5 spend fewer tokens, and the pull-request template asks for a short note on the availability and data-handling status of any new API feature.

The setting is effort, sent in the Messages API as `output_config.effort`, for example `output_config={"effort": "low"}` in the Python SDK. The note can record three things. Effort is available on select models rather than all of them, and Claude Sonnet 5 is among those supported. It is eligible for zero data retention, with restrictions that apply to Covered Models. It is also eligible for HIPAA readiness. The Covered Models caveat should stay attached wherever the zero data retention line is copied.